A market-intelligence tool fills large tables of company data by following links from page to page. It runs on Claude Fable 5, feels slow and costly, and the developer is about to build a lead model that farms work out to a helper model.

Lowering effort, the per-request setting that trades cost for intelligence, deserves a trial before that orchestrator design. Anthropic tested both on DeepWideSearch, 220 questions combining many-row collection with multi-hop retrieval, with 3 runs per configuration. Claude Fable 5 at `low` effort matched an orchestrator with a Claude Sonnet 5 worker at 29% lower cost. It took 4.5 minutes per problem, compared with 7.9 minutes at the default effort.

The developer should run sample tables through Claude Fable 5 at `low`, record accuracy, cost and elapsed time, and treat that result as the baseline any two-model design must beat.